Prompt engineering gives a Claude API developer a way to steer response length. Current models (Claude Fable 5.2, Claude Opus 5.6, Claude Sonnet 5.6 and Claude Haiku 5.5) give engaging responses, which suit applications that call for rich, human-like interaction. Where shorter answers are preferred, the developer shapes the prompt so that it guides the model toward the wanted length. A tutoring app might keep the engaging style, while a status widget's prompt might ask for a single sentence.